The Claude Code denial "a hook changed this call's input after auto mode reviewed it" appears in auto mode when a `PreToolUse` hook rewrote a tool call through `updatedInput` with no `permissionDecision`. Interactive terminal and VS Code sessions on a direct Anthropic API connection show it. Afterward, Claude can issue the changed call again so that the server reviews it. You can leave the hook unchanged unless Claude tells you in its reply that auto mode couldn't check the call.